Baton is a plugin listed in the Claude marketplace. Its listing describes it as persistent memory for long-running work: the tasks a person is working on, the decisions made along the way and the next steps all survive between Claude Code sessions. When a piece of work spans more than one session, Baton carries that record from one session into the next.